**Version history: the variant manifest contract in claude-for-manufacturing**

The variant manifest is the table of design variants that the `design-space-explore` skill passes to the `trade-study-report` skill in the claude-for-manufacturing plugin (GitHub repository anthropics/claude-plugins-official). Its optional header field `cad_backend` names the CAD system behind the variants.

**Version 2.** A manifest of this version may carry a `cad_backend` value naming a second CAD backend.

**Version 3 (2026-10-13).** That second backend was removed from the allowed values, because it had never been wired up. Nothing else in the contract changed. A version 2 manifest that still carries the removed value is read under the contract's missing-behavior rules, which tell the consumer what to do with absent or unexpected data. When `cad_backend` holds anything other than `fusion` or `none`, `trade-study-report` takes the rows as given and says that the named backend is not one the plugin supports, so its document references cannot be reopened.

**Version 4 (current).** The row `status` gained the value `reused_existing`, for a variant document with the same name and parameter values that already existed from a partial batch or a re-run and was measured instead of created again. `trade-study-report` scores such a row just as it scores a `generated` one, treats its `document_ref` as pointing to the existing document, and says that the variant was reused.

Fusion is today the single implementation behind the CAD adapter interface. The contract keeps `cad_backend` even with one backend, so that a CAD connector arriving later fits in as a new enum value with no redesign.